**Passing several directories, plugins, or MCP configs to Claude Code's agent view**

Opening agent view (research preview) with more than one extra directory means writing the flag again for each path, because `claude agents` doesn't support listing values after a single flag the way `--add-dir a b c` does. The same once-per-value rule covers local plugins and MCP server configs. For file access to another directory use `--add-dir <path>`, for a plugin stored in a local directory use `--plugin-dir <path>`, and for MCP servers defined in a file or JSON string use `--mcp-config <file-or-json>`.

```bash
claude agents --plugin-dir <path> --plugin-dir <path>
```